**Mid-conversation system messages and trailing status lines**

A mid-conversation system message preserves the prompt cache on the Claude Messages API, and so does a status line placed at the end of the newest user turn. Anthropic tested a 25-token addition in each position in October 2026 on Claude Fable 5.1, Claude Opus 5.5, Claude Sonnet 5.5 and Claude Haiku 5.5, with the 5-minute cache and automatic caching. Each request read all 101,000 cached tokens of the conversation and wrote only the new text.